**Does a key admin role on Claude get control over our KMS keys?**

*Experienced AWS admin here. Before I hand out the `aws-external-anthropic` encryption key actions on Claude Platform on AWS, can they modify anything inside AWS KMS?*

No. `RegisterKey`, `GetKey`, `ListKeys`, `UpdateKey`, and `DisableKey` operate on customer-managed encryption key (CMEK) registrations. A registration is your organization's record that a given AWS KMS key ARN is registered. `RegisterKey`, for instance, authorizes `POST /v1/organizations/external_keys`, which adds to that record.

None of the five actions creates a key in AWS KMS, changes one, or disables one, despite what names like `UpdateKey` and `DisableKey` suggest. They are account-scoped, so grant them with `Resource: "*"`. A workspace ARN on them has no effect.